**Putting user groups on different Claude Code plugin channels**

An organization may want a pilot group on early-access builds of a Claude Code plugin and everyone else on stable builds, without leaving the decision to individuals. Ordinarily each user picks a channel by adding one of two marketplaces that point at different refs of the plugin. To assign channels by group instead, an admin hands each group the matching marketplace through its own `extraKnownMarketplaces` entry.